**Per-Action Approval Compared with Sandboxing in Claude Code**

In October 2025 Anthropic began shifting Claude Code away from asking about each action and toward sandboxing. The two approaches differ in when the user is involved and in what does the protecting.

| | Per-action approval | Sandboxing |
|---|---|---|
| Basic idea | Claude asks permission action by action | Boundaries are defined in advance, and Claude works more freely inside them |
| When the user is asked | Constantly | Less often; when Claude tries to access something outside the sandbox, the user is notified immediately and chooses whether to allow it |
| Anthropic's assessment | Slows development and can cause "approval fatigue", where users might not pay close attention to what they approve | Commands are safer by default, and Claude can run more autonomously |

Sandboxing in Claude Code is built on operating system-level features and has two boundaries. Filesystem isolation confines Claude to accessing or modifying specific directories, which is particularly important in keeping a prompt-injected Claude from altering sensitive system files. Network isolation confines Claude to approved servers, so that a prompt-injected Claude cannot leak sensitive information or download malware.

The limits are set through a sandbox runtime that Anthropic introduced on October 8, 2025 as an open source research preview. It lets a developer state exactly which directories and network hosts an agent may reach, without the overhead of spinning up and managing a container, and it can wrap arbitrary processes, agents and MCP servers. Claude Code applies this runtime to its bash tool, so commands run within the limits that the user has defined.